**Redirected metadata and token requests**

If a metadata request or a token request gets a redirect in reply, Claude Desktop on 3P doesn't follow it, and updating the app changes nothing because every version behaves this way. That holds even in releases from 20.10192.0, which accept a slash-only 307 or 308 redirect from a managed MCP server (an organization-deployed connector). The stricter rule applies to a different party, the managed server's authorization server.